**Q: We rotate keys often and want one per tool. Is there a cap on admin API keys in Claude for Government, and do old ones use it up?**

Each organization can hold up to 50 active admin API keys. The limit is one shared count, whatever the keys read: keys for the **Compliance activity feed**, keys for **Usage and cost reports**, and keys that read both all come out of the same 50.

Revoked keys don't count toward the limit, so frequent rotation won't exhaust it as long as you revoke the old keys. Keys never expire, which means an old key that nobody revokes keeps occupying one of the 50 places.